# Decision guide: message threads or compaction for a growing conversation

Two Claude API features address conversations that get big, and they solve different problems. A message thread (beta) keeps the conversation on the server so that the client stops re-uploading it. Compaction replaces earlier turns with a summary that the API writes.

**Are requests slow because the payload is large?** Use a message thread. The Claude Cookbook advises one for any long or heavy multi-turn conversation, such as a chat that opens with many scanned pages.

**Is each task just a few calls of plain text?** A thread has little payload to save there. The cookbook's own desk agent fell into this group.

**Are you hoping to lower the bill?** A thread won't do that. It shortens upload time, but Claude still reads every token of the conversation on each call. In the cookbook's test on Haiku 5.5, published November 2, 2026, cost came out equal with and without threads.

**Is the conversation about to outgrow the context window?** Use compaction. Since a thread leaves the token count unchanged, the earlier turns still need condensing, and compaction supplies a summary to take their place.

**Does it matter whether a user waits for that summary?** Writing it takes time. If the wait is unacceptable, request compaction on demand, where a separate request returns the summary, and send that request in the background so that no turn is held up. Compaction triggered at a token threshold behaves differently, because the request that crosses the threshold has to write the summary before answering.

| Problem | Feature |
|---|---|
| Large uploads on every turn | Message thread |
| History exceeds the context window | Compaction |
| No turn may wait for a summary | On-demand compaction in the background |